# Annotated session: four turns in a garden planner, seen from the Claude cache

A garden-planning app calls the Claude Messages API with prompt caching. The cached prefix has three levels in fixed order: `tools`, `system`, `messages`. Invalidation runs downstream, so a change affects its own level and all later ones.

**Turn 2: the gardener uploads a photo of a shady bed.** The image is a content block in a user turn and can be cached. Its arrival still invalidates the messages cache, as adding or removing an image does anywhere in a prompt. Tools and system are unaffected.

**Turn 4: she turns on citations for the seed catalog.** Enabling or disabling citations modifies the system prompt, so system and messages are invalidated while tools hold. The web search toggle works the same way for the same reason, and a switch between `speed: "fast"` and standard speed hits the same two levels.

**Turn 6: the app starts sending `output_config.effort` explicitly.** The value equals the model's default, which is equivalent to leaving it out, so nothing is invalidated. A different value could have invalidated message blocks, and on some models the tools and system caches. On models that support per-message effort, a `role: "system"` message inside `messages` can carry the change with the prefix intact.

**Turn 8: a deployment rewrites the description of the frost-date tool.** Tool definitions sit at the first level, so an edit to a name, description or parameter invalidates the entire cache.

| Turn | Tools | System | Messages |
| --- | --- | --- | --- |
| 2 | valid | valid | invalidated |
| 4 | valid | invalidated | invalidated |
| 6 | valid | valid | valid |
| 8 | invalidated | invalidated | invalidated |